IP validation is how `mcp-proxy`, the proxy in the Claude Enterprise MCP tunnel stack, protects against server-side request forgery. Allowing `0.0.0.0/0` removes that protection, and so does `disable_ip_validation`. When the log shows `IP validation failed` for an MCP server, leave validation on. Add the address to `upstream.allowed_ips` only if it's legitimate, for example an address in a Kubernetes Service range outside RFC 1918.